**Raising the event read limit on Docker Compose (self-hosted Claude Managed Agents)**

The event read limit is the most bytes of one thread's events that a self-hosted Claude Managed Agents server will read into memory, and a session ends when a turn reads a thread beyond it. In the Docker Compose deployment, the `cma-server` container starts with no memory limit, and that produces a read limit of 512 MiB.

Give the container memory rather than editing `limits.max_event_read_bytes` by itself. A higher setting without more memory can run the server out of memory, while a higher memory limit lifts the read limit through the setting's default of `0`: 1 GiB at 6 GiB of memory, 2 GiB at 10 GiB.

1. Open `docker-compose.yml` and assign the `cma-server` service a memory limit of at least 6 GiB.
2. Hold off until sessions are idle and their sandboxes have stopped. Recreating the container earlier can interrupt sessions or lose memories that haven't been saved.
3. Use a terminal in which no `ANTHROPIC_`, `CMA_`, `SSL_CERT_` or proxy variables are set. Keep the `COMPOSE_FILE` value or `-f` options that originally started the stack, and run:

   ```bash
   docker compose up -d --force-recreate cma-server
   ```

4. Confirm that the container reports `healthy`:

   ```bash
   docker compose ps cma-server
   ```

To see which limit the server actually computed, look for the `event read limit` line in its startup log.